A team lead at an energy utility worries that an engineer will return from a few days of AI training and then be left alone to apply it. He asks what follows the in-person part.

In Anthropic's Frontier Deployed Engineer Residency, the first program of Claude Frontier Academy, the 4-day intensive is followed by a longer stage called the residency. Residents spend 12 weeks leading a Claude deployment at their own organization. During that time they have cohort-based mentorship and support from Anthropic engineers; the Academy's cohorts are small groups with peers from other leading organizations. The work thus moves from the simulated enterprise of the intensive to the resident's real employer, with the resident in the lead. When the 12 weeks end, residents are assessed on a final practical for the Claude Frontier Deployed Engineer badge.